**Q: Sanity check from someone who has shipped a few SDK integrations: with Zoom's Meeting SDK, I have to ask for control of a remote camera and wait for an answer before moving it, right?**

Right, unless you can already control it. In the Zoom plugin's Windows Meeting SDK guide, the app first calls `CanControlCamera()` on `IMeetingCameraHelper`, the helper for remote PTZ (Pan-Tilt-Zoom) cameras. When that returns false, the app calls `RequestControlRemoteCamera()` and then waits for a callback confirming that permission was granted. If the request returns anything other than `SDKERR_SUCCESS`, it failed, possibly because the user has no PTZ camera.

```cpp
if (!cameraHelper->CanControlCamera()) {
    SDKError err = cameraHelper->RequestControlRemoteCamera();
    if (err != SDKERR_SUCCESS) {
        // Request failed - user may not have PTZ camera
    }
    // Wait for callback to confirm permission granted
    return;
}
```